Output styles in Claude Code are injected into the system prompt at session start and overwrite the default system prompt. They are never compacted. Anthropic rates their context cost as high because they occupy the context window, and recommends them for significant role changes, such as turning a code assistant into a general assistant.